Rafael, a security engineer at a software vendor, filled in **Auto mode rules** on the **Capabilities** page of the Enterprise Admin Console. A developer then shows him that Claude Code in her VS Code window doesn't follow those rules.

That field applies to tasks and Code sessions in Claude Desktop. It doesn't apply to Claude Code in the terminal or in VS Code. Adding Auto mode's deny rules (`autoMode`) to the JSON on the console's **Claude Code** page doesn't help either, because Claude Code ignores them there. It also ignores `allowManagedPermissionRulesOnly` and `sandbox.filesystem.allowManagedReadPathsOnly` in that JSON.

All three need managed settings on the computer. If Rafael can't give them up, he should keep managed settings on developers' computers beside the console and define them there.